**Skipping the "add value" step for unrestricted tag keys**

A workflow that registers each value before tagging a project breaks on tag keys that accept any value. In the project tags beta of the Claude Admin API, you can neither add values to those keys nor list their values. Drop the extra step and put the value straight on the project. Attempting the add or the listing produces a `400` error whose code is `tag_key_not_list`.